**Q: Checking my reading: for Zoom Phone account settings and alerts, there's no plain scope without a suffix, only admin and master ones?**

Correct. In the granular-scopes reference of the Zoom plugin from Anthropic's knowledge-work-plugins repository, every endpoint in the Zoom Phone Accounts table and the Zoom Phone Alerts table lists scopes that start with `phone:` and end in either `:admin` or `:master`. No unsuffixed base scope is given for them. Get alert setting details, for example, lists only `phone:read:alert_setting:admin` and `phone:read:alert_setting:master`.

This is specific to those groups. Elsewhere in Zoom Phone, the Audio Library endpoints do list base scopes such as `phone:read:audio`, and most webinar endpoints list a base scope too.